If the download of a Go module version succeeds from the `proxy.golang.org` cache but the checksum step fails, a Claude Managed Agents (beta) sandbox on `limited` networking has the smaller of two problems with unlisted module hosts. Editing `allowed_hosts` and setting `GOPRIVATE` can both be skipped. The agent only has to tell Go not to check that host against `sum.golang.org`, a choice that is safe to make for trusted hosts alone. Any host placed in `GOPRIVATE` for another module must be included here too. The setting is `GONOSUMDB`:

```bash
go env -w GONOSUMDB=go.example.com
```